Async tools affect how far a budgeted Claude Managed Agents session can spend beyond its cap. A session budget is a hard ceiling that stops new model requests once the session's cost at list rates reaches it. Scripts and calls that are still open at that moment can continue, though, so with async tools the cost can move further past the cap than it otherwise would.